**Moving from a one-off script to a long-lived service**

A service that restarts, picks up sessions created elsewhere or overlaps turns goes beyond what the Python reference client for Claude Managed Agents async tools supports. That code assumes a single turn in flight on a session its own process made, and it forgets handled events when the process ends. To run each call once across restarts, record its event ID before starting it and its result before sending it, in storage that outlives the client. Replay after a dropped stream can also launch a call for a subagent thread that has already ended, unless the handler watches `session.thread_status_terminated`.